**What is the desk_agent folder in the Claude Cookbooks for? Is it a real insurance product?**

It isn't a product. `latency_optimization/desk_agent` in the anthropics/claude-cookbooks GitHub repository is the eval behind the latency cookbook. It sets up a desk assistant for auto claims at Acme Insurance, a made-up insurer, and all the people, shops, claims and policies in its data are invented, so any resemblance to real ones is coincidental. The scenario works like this: an adjuster gives the assistant a single task concerning a single claim. The assistant works from a long policy manual placed in its system prompt, uses tools to look up what it needs, and ends by calling the recorder tool that belongs to that task.